Translating a Claude Managed Agents cURL request, or a snippet from another language's SDK, into PHP by analogy is unreliable, because the names and shapes in the Anthropic PHP SDK cannot be safely guessed from them. One detail of that kind is the session argument spelled `environmentID` in `$client->beta->sessions->create`. When a needed class, method, namespace or field is unfamiliar, the developer should look it up in the PHP SDK repository or on the relevant documentation page.